**Response fields of List Bundle Targets**

A List Bundle Targets response from the Claude API (beta, `GET /v1/organizations/claude_tag/bundles/{bundle_id}/targets`) has two fields:

- `data` is an array of `BetaClaudeTagBundleTarget` objects, the Bundle Targets on the current page, newest first.
- `next_page` is a string cursor for the following page, or null on the last page.

Each Bundle Target represents an organization-owned Slack channel or Slack workspace to which the Claude Tag Bundle is attached.